An infrastructure lead, Dmitri, finds hand-built HTTP requests to /v1/organizations/external_keys scattered through his team's Go scripts. He wants typed calls in their place before he hands the code to a new hire.

The Anthropic Go SDK covers that path with the beta service `client.Beta.Organization.ExternalKeys`, which manages an organization's external keys and represents each one as `anthropic.BetaExternalKey`. Six methods are available:

- `New` creates an external key.
- `Get` retrieves one by ID.
- `Update` changes one by ID.
- `List` returns the organization's external keys.
- `Delete` removes one by ID.
- `Validate` validates one by ID.

Dmitri can replace each raw request with the matching method. He should not confuse this service with `client.Beta.Organization.APIKeys`, a separate beta service that uses /v1/organizations/api_keys.